Jus Mundi says, in its Claude marketplace listing for Jus AI by Jus Mundi (Light Mode), that it pairs two things: what it calls the world's largest curated arbitration database, and the agentic intelligence of Jus AI. By Jus Mundi's account, the pairing helps users analyze cases, identify winning arguments and deliver verified citations across multiple jurisdictions and languages.